**Auto mode and bypass permissions mode in the built-in browser**

Auto mode and bypass permissions mode are permission modes in which Claude Desktop on third-party (3P) 19.28495.1 or later lets Claude open, read, and act on sites in the built-in browser without a question, including pages behind the user's sign-in. This applies in a task or a Code session on the device; earlier versions ask in both modes. The app still asks about sites on Anthropic's list of financial sites, private network sites (with some exceptions), and sites that the site safety check flags for confirmation, unless the flagged site is listed in `builtinBrowserAllowedDomains` under the `block` policy.